A museum audio-guide company keeps a spreadsheet of every outside service that its app depends on, with columns for release stage and governing terms. The engineer who added a row for Anthropic's option to hold Claude safety data in the company's own bucket has left both cells empty.

The row is for Enterprise Frontier Safeguards (EFS), whose customer-owned storage keeps a workspace's Sealed Safety Data in a bucket in the customer's cloud account. In the release-stage column goes "beta." For the terms column, EFS is available under the company's agreement with Anthropic. Examples of that agreement include:

- the Internal use only terms
- the Commercial Terms of Service, at https://www.anthropic.com/legal/commercial-terms
- the Service Specific Terms, at https://www.anthropic.com/legal/service-specific-terms

The engineer can paste the two links into the sheet and mark the dependency as a beta offering.